**Copying one code block or a whole response in Claude Code**

To take a single code block out of a Claude Code response, or to take the entire response, a user chooses from an interactive picker that appears when code blocks are present. The command that opens it is `/copy`, introduced on February 26, 2026 in Claude Code 2.1.59. People who want the whole response every time can bypass the picker on future uses by choosing "Always copy full response", an option that arrived in 2.1.63 on February 28, 2026.